The LetsBot connector supplies Claude with six tools for reading and editing contacts and chats held in LetsBot, a WhatsApp Business management platform. Four of them read: `get_contacts`, `get_contact`, `get_my_chats` and `get_unread_contacts`. The remaining two write, with `create_contact` adding a contact and `update_contact` changing one.